Limiting direct messages to your own account on a Claude Code Discord channel (research preview) takes a pairing code and two commands. The bot supplies the code when you send it a DM, as long as the Claude Code session was launched with the `--channels` flag. Pass the code to `/discord:access pair <code>` in Claude Code to link the account. After that, `/discord:access policy allowlist` locks access down to the account you paired.